**Questions and answers: "The last mile is the spec"**

**Who was listed to give this session?**
Hitoshi Tsuyuki and Sumiki Hori, both of Tsukumo Labs Inc., appeared on the Code with Claude agenda as its speakers.

**Where was it placed, and in what language?**
The agenda put "The last mile is the spec" on the Founder stage and noted that it was presented in Japanese.

**What does Tsukumo Labs produce?**
Its output is reviewed specs that run as Claude-powered agents. The raw material for those specs is desktop traces, which are records of desktop activity gathered on an opt-in basis.

**Which part of a Claude-powered product does the session description call the bottleneck?**
It points to a missing observation layer that sits upstream of every prompt. The description says that this holds for most Claude-powered products, and it explicitly sets aside two other candidates, the model and the harness (the software that runs the model).

**How does that claim relate to the company's own work?**
The description reports that Tsukumo Labs, six months into enterprise AI work in Japan, kept running into a single wall. That wall was segmenting noisy, cross-app activity into stable patterns. The difficulty arises while observed desktop activity is being turned into a spec, and the description places the general bottleneck in a similar position, before any prompt.